**Q: I've got a pile of UI screenshots and an accessibility checklist. Is the image-checking thing in Claude only for brand and marketing work, or could it handle this?**

It isn't limited to marketing. Claude Opus 5.5 can check any folder of images against a written set of rules. Brand guidelines for marketing assets are one case, accessibility rules for UI screenshots are another, and a style guide for a batch of design exports works the same way. The model holds the rules document and the images together and compares one against the other across the whole folder. For your screenshots, put the checklist in the same folder as the images, point a Claude Cowork project at that folder, and ask Claude to audit each screenshot against the checklist.